A graduate student has just cloned the anthropics/claude-cookbooks repository from GitHub because he wants to learn how Claude can condense research material. He opens the folder for the "Summarization with Claude" guide and is unsure which item to read first, where the sample inputs are kept, and where the testing code sits.

The folder is `capabilities/summarization`, and its README lists three items:

- `guide.ipynb` is the main tutorial notebook.
- `data/` holds the data files for examples and testing.
- `evaluation/` holds the evaluation scripts, which use Promptfoo.

Each of his questions maps to one entry. For the lesson itself, he opens `guide.ipynb`. When he wants the files used for examples and tests, he looks in `data/`. Once he is ready to look at evaluation, he turns to `evaluation/`, where `evaluation/README.md` gives the instructions.